The `caching` object on the Claude Messages API advisor tool (beta), which lets an executor model consult an advisor model, works as an on/off switch for prompt caching of the advisor's transcript. It differs from `cache_control` on content blocks, which marks a breakpoint. With `caching` enabled, the server determines where the cache boundaries go.

```json
{
  "type": "advisor_20260301",
  "name": "advisor",
  "model": "claude-opus-5-6",
  "caching": {"type": "ephemeral", "ttl": "5m"}
}
```